**`--confine-repo-settings`**

This Claude Code self-hosted runner flag chooses the mode of the repo-settings guard, which scans each repository's committed settings. It accepts three values:

* `warn`, the default, logs a violation and still spawns the session.
* `enforce` refuses the session.
* `off` disables the scan.

Use `enforce` when hardening for production:

```
--confine-repo-settings enforce
```

The guard runs regardless of `--trust-workspace`. Self-hosted environments are in public beta on Team and Enterprise plans.